Ravi, a DevOps engineer, is moving a results-download script to his company's AWS account. The old version sent an API key in a bearer header. Now he holds an access key ID, a secret access key and a session token, and he must work out where each one goes.

For Retrieve Message Batch results on Claude Platform on AWS, the example request is signed with AWS SigV4, the AWS request-signing scheme, for the service name `aws-external-anthropic`. The `--aws-sigv4` option names the region and service, `--user` carries the key ID and secret, and the session token travels in the `x-amz-security-token` header:

```bash
curl https://aws-external-anthropic.$AWS_REGION.api.aws/v1/messages/batches/$MESSAGE_BATCH_ID/results \
    -H 'anthropic-version: 2026-10-21' \
    --aws-sigv4 "aws:amz:$AWS_REGION:aws-external-anthropic" \
    --user "$AWS_ACCESS_KEY_ID:$AWS_SECRET_ACCESS_KEY" \
    -H "x-amz-security-token: $AWS_SESSION_TOKEN" \
    -H "anthropic-workspace-id: $ANTHROPIC_AWS_WORKSPACE_ID"
```

The call streams the Message Batch's results as a `.jsonl` file, one request per line.